**Claude asked to call my own function, yet the API trace has no tool span. Shouldn't the Claude API record that?**

It doesn't. When the model asks to use a tool that your application runs, such as a custom tool, the Claude API emits no tool span. The OpenTelemetry span for such a tool is `anthropic.custom_tool_use <tool>`, and the Anthropic SDK is its only source. It covers each use of a tool that the application defines and that a tool runner runs, and the tool runner emits it. If you want these calls to appear under that name, have a tool runner in the SDK execute the tool.